The system prompt of a motorsport fan app says: "Check the internet for race results, use only the official series sites, and look at most three times." Its Claude Messages API requests carry no tools, and no fresh results ever show up.

A Messages API request uses web search when its `tools` include a `web_search` tool, which gives Claude real-time web content and returns citations. The developer picks one of three versions: `web_search_20250305` (basic), `web_search_20260209` (adds dynamic filtering of results) or `web_search_20260318` (adds response inclusion control).

The remaining instructions map to settings on that same tool. The cap of three goes in `max_uses`, the official sites go in the domain lists, and the fan's location can go in `user_location`. If Claude exceeds the cap, the API still returns a 200 response, with the error code `max_uses_exceeded` inside the `web_search_tool_result` block.